**Recovering files skipped when a Claude Design project moved**

Files skipped during a project's move from standalone Claude Design to Claude get no second chance to move. To keep them, download the project as a .zip file from the standalone site before it closes on December 14, 2026, since the download contains them. They otherwise sit in the read-only standalone copy and get deleted at some point after the closing. To identify them, open the moved project in Claude and check "Left out" in its "Move report."